**I'm used to capping thinking with a number in `MAX_THINKING_TOKENS`. Does that still give me a fixed budget in Claude Code sessions in Claude Desktop?**

Only on some models. Where a model has adaptive reasoning, that feature controls how deep the thinking goes, so Claude Code disregards the number in a positive `MAX_THINKING_TOKENS` value.

Opus 4.6 and Sonnet 4.6 let you use a fixed thinking budget if you set this variable:

```
CLAUDE_CODE_DISABLE_ADAPTIVE_THINKING=1
```

There is no fixed-budget mode on Fable models, Sonnet 5 and later, Haiku 5.5, or Opus 4.7 and later. Those models use adaptive reasoning all the time.